When new sessions in the new unified Claude experience open on Claude Sonnet 5.5 at low effort and only Sonnet and Haiku models are available, that matches how the experience behaves with Efficient mode turned on in an Enterprise organization. The restriction is limited to the unified chat and Cowork experience and leaves other products alone. That starting model and effort level aren't fixed: Anthropic may change them once cheaper models arrive, aiming to balance cost against performance.